**Q: Price for the sped-up Claude Fable 5.2?**

The faster option, called Fast mode, costs $16 per million input tokens and $80 per million output tokens for Claude Fable 5.2. Those are the rates Anthropic gave when it announced availability on November 9, 2026. Output tokens are therefore priced at five times the rate of input tokens. As a worked example, usage totaling one million input tokens and one million output tokens in Fast mode comes to $16 plus $80, or $96. For that price, Fast mode delivers Claude Fable 5.2 output at up to 2.5 times the speed. On subscription plans, Fast mode runs on usage credits.